Hospitality software for a hotel group has a working Python function that summarizes one sublease, but its longest agreements surpass Claude's context window. Meta-summarization (summarize chunks, then combine them) reuses that function. Anthropic's example with Claude Opus 5.6 slices the text into 20,000-character chunks, calls `summarize_document()` on each and makes one final `client.messages.create` call. The prompts are shortened here:

```python
import anthropic

client = anthropic.Anthropic()


def summarize_document(
    text, details_to_extract, model="claude-opus-5-6", max_tokens=16000
):
    details_to_extract_str = "\n".join(details_to_extract)
    prompt = f"""Summarize the following sublease agreement. Focus on these key aspects:

    {details_to_extract_str}

    Sublease agreement text:
    {text}
    """
    response = client.messages.create(
        model=model,
        max_tokens=max_tokens,
        messages=[{"role": "user", "content": prompt}],
    )
    return next(block.text for block in response.content if block.type == "text")


def chunk_text(text, chunk_size=20000):
    return [text[i : i + chunk_size] for i in range(0, len(text), chunk_size)]


def summarize_long_document(
    text, details_to_extract, model="claude-opus-5-6", max_tokens=16000
):
    details_to_extract_str = "\n".join(details_to_extract)
    chunk_summaries = [
        summarize_document(
            chunk, details_to_extract, model=model, max_tokens=max_tokens
        )
        for chunk in chunk_text(text)
    ]
    final_summary_prompt = f"""Combine the following summaries of the document from different truthful sources into a coherent overall summary:

    <chunked_summaries>
    {"".join(chunk_summaries)}
    </chunked_summaries>

    Focus on these key aspects:
    {details_to_extract_str}
    """
    response = client.messages.create(
        model=model,
        max_tokens=max_tokens,
        system="You are a legal expert that summarizes notes on one document.",
        messages=[{"role": "user", "content": final_summary_prompt}],
    )
    return next(block.text for block in response.content if block.type == "text")
```

The `chunk_size` value counts characters, and the same `model` and `max_tokens` pass through to every call.